**One subagent out of several seems to be misbehaving in my Claude Managed Agents run. Where do I look to watch only that one?**

Use session threads. In Claude Managed Agents (beta), a thread is the event stream of one subagent within a multiagent session, and the thread endpoints sit under `/v1/sessions/{session_id}/threads`.

Start with `GET /v1/sessions/{session_id}/threads` to list the session's threads. Retrieving one with `GET /v1/sessions/{session_id}/threads/{thread_id}` shows its `agent` snapshot and `status`. Once you have the right thread, append `/events` to that path to read its past events, or `/stream` to follow it over server-sent events (SSE).

In the Python and TypeScript SDKs these calls live under `client.beta.sessions.threads`, and in Go under `client.Beta.Sessions.Threads`. Direct HTTP requests must include `anthropic-beta: managed-agents-2026-04-01`.